Some contract problems stop a deal until they are fixed. Terms may conflict with regulatory obligations, IP provisions may put core assets in jeopardy, data protection requirements for regulated data may be absent, or liability protections may be uncapped or materially insufficient. Because the organization cannot go forward with these unresolved, the `/review-contract` skill in the Legal plugin of Anthropic's knowledge-work-plugins repository places them in Tier 1 of its three-tier Negotiation Priority Framework, named Must-Haves (Deal Breakers).